**Q: We've had an Anthropic account for ages but only just started using Claude on Amazon Bedrock. Do we count as "new" for that Fable 5.1 thinking-block 400?**

Possibly, because Bedrock uses its own clock. On Amazon Bedrock and on Claude Models on Google Cloud (Google managed), newness goes by your first use of any Claude model there.

Here is the rule, from September 1, 2026. On Claude Fable 5.1, the API checks that nothing before a thinking block has changed. If `system`, `tools`, or an earlier message changed, replaying the block returns a 400 error for accounts that are new on or after August 31, 2026. So if your first use of any Claude model on Bedrock fell on or after that date, expect the 400 when you edit history and resend a thinking block.